`text()` is the name of two different methods used when reading a `Message` in the Anthropic Java SDK. On a content block from `message.content()`, `text()` gives a result that is checked with `ifPresent`, so the lambda runs only when a text block is there. On that text block, `text()` gives the text itself.

```java
message.content().forEach(contentBlock ->
    contentBlock.text().ifPresent(textBlock -> IO.println(textBlock.text())));
```

The snippet uses `IO.println`, as in JDK 25 examples; on an earlier JDK, write `System.out.println` in its place.